"Hook seems slow" is a troubleshooting entry in the README of hookify, Anthropic's plugin for defining hooks in markdown rule files. It gives three recommendations. Patterns should be kept simple, avoiding complex regex. Rules should use specific event types such as `bash` or `file` instead of `all`, the type that triggers on every event. The number of active rules should be limited.